The move of AI agents out of pilot projects and into production systems is what Accenture, Boston Consulting Group (BCG) and Deloitte expected 2026 to mark. Each of these services providers gave its own forecast for the year, covering conversational interfaces, business impact and workforce transformation respectively. Their views were collected in the 2026 State of AI Agents report from Anthropic, in its sixth chapter, titled "Outlooks and perspectives".